Before each shift, a support lead exports his messages to a file and hands the file to an assistant tool for a summary. By the time he reads the summary, new messages have arrived and some listed ones have already been read. The message sweep in Claude Cowork avoids the export step. Slack, Teams and Gmail are read live through connectors, which let Claude work directly with those tools, so the topic-grouped sweep reflects what is actually sitting unread right now. He adds a connector for each tool, including Microsoft 365 for Teams, and asks Claude to sweep his unread Slack DMs and mentions, Teams activity feed and Gmail inbox from the last 24 hours.